**Q: Amazon Bedrock gave me a 400 reading "the response could not be completed to match the schema." Is my JSON schema invalid?**

That message is how Amazon Bedrock reports a schema enforcement failure for Claude's JSON outputs. On the Claude API, models later than Claude 5.5 can report a response that doesn't match the schema as a 200 with `stop_reason: "schema_enforcement_failed"`. Bedrock doesn't deliver it that way: the request returns a 400 error instead, and for JSON outputs the error carries the wording you quoted.

Streaming on Bedrock differs again. The stream ends with an error, and that error might not give the reason, so you can't count on matching the same text there. Handle this case in your error path on Bedrock.